`retrying` is a `retry_status` type on `session.error` events in Claude Managed Agents (beta, Claude API); `retry_status` tells the client what to do next. With `retrying`, the server is retrying automatically and the client should wait. The same error type may fire again as `retrying`, and then once as `exhausted` when the retry budget runs out. The object looks like this:

```json
{"type": "retrying"}
```